# How to refresh a customer's access token in Linked billing (Python)

Linked billing, part of the Claude Platform OAuth beta, gives each linked customer an OAuth access token that can bill only that customer. A refresh token renews it. A connection is the record that ties the customer's Claude organization to one of your user profiles.

**1. Model the stored record.** Anthropic's Python refresh sample keeps a `ConnectionTokens` dataclass for each connection. It has `refresh_token` and `access_token`, both declared with `field(repr=False)`, plus `expires_at`, `refresh_expires_at`, `on_hold` and `hold_reason`. You write `load_tokens(connection_id)` and `save_tokens(connection_id, tokens)` for your own secret store.

**2. Read the client assertion.** This JWT authenticates your app to `auth.claude.com`. The sample reads it from the file that `CLIENT_ASSERTION_FILE` names.

**3. Post the JSON body.** The `httpx2` library comes with the Anthropic SDK. This excerpt shows the successful path only:

```python
import os
import time
from pathlib import Path

import httpx2

tokens = load_tokens(connection_id)
request = {
    "grant_type": "refresh_token",
    "refresh_token": tokens.refresh_token,
    "client_id": "clid_01ABcDeFgHiJkLmNoPqRsTuV",
    "client_assertion_type": "urn:ietf:params:oauth:client-assertion-type:jwt-bearer",
    "client_assertion": Path(os.environ["CLIENT_ASSERTION_FILE"]).read_text().strip(),
}
issued_at = int(time.time())
response = httpx2.post(
    "https://auth.claude.com/v1/oauth/token",
    json=request,
    timeout=httpx2.Timeout(10, connect=2),
)
body = response.json()
expires_at = issued_at + body["expires_in"]
refresh_expires_at = issued_at + body["refresh_token_expires_in"]
```

The timeout allows 2 seconds to connect and 10 seconds for an answer. Don't add automatic retries, because a late retry ends the customer's link.

**4. Store the result.** A `200` response carries `access_token`, `refresh_token`, `expires_in` and `refresh_token_expires_in`. Save both new tokens, since the refresh replaces the refresh token that you sent. The two expiry times are Unix seconds, counted from `issued_at`, which is taken before the request goes out.

Production code also needs a lock, a saved hold before sending, and handling for failed responses.